**The main rule for async tools on Claude Platform**

The main safety rule for async tools on Claude Platform concerns risky steps such as deploys, refunds and payments. When one of these steps depends on a prior approval or check, the application's own code has to enforce that dependency. An async tool is one whose result can appear much later in the conversation than its call, and Claude goes on working in the meantime. It may therefore call the risky tool while the approval or check is still unresolved. How Claude interprets a tool result is not a dependable barrier against that call.